Code that builds its own JSON bodies for a cached, resumable turn has one extra layout rule on Claude Models on Google Cloud (Google managed). With prompt caching and Resumable Messages (beta, header `resumption-2026-10-08`) used together, whatever changes at the top level between the turn's requests, along with the `resumption` field, must be written later in the body than the conversation itself. In other words, `messages` comes first relative to those fields, in each request. Anyone calling through the Python, Go, Java, or PHP SDK skips the ordering and holds `max_tokens` constant across the turn.